**New to this. One test user's Claude sign-in ID token has `email` but no `email_verified` at all. Is that a bug?**

It's expected. With signing in with Claude, a Beta Service, `email_verified` needs the `email` scope and is either `true` or absent, never `false`. At sign-in, treat an absent claim as unverified.

A sign-in's ID token has it set to `true` when the person signed in to Claude in one of three ways. With Google, Google reports the address as verified. With their organization's single sign-on (SSO), the address is on one of the organization's verified domains. With an emailed sign-in link or code, Anthropic sent it to the address and the person used it. An ID token from a refresh has no `email_verified`.